To build an engagement chart for a genomics institute, a business intelligence analyst wants one measure of how much people write to Claude in research sessions and another of how often skills get used. After staff shifted to working inside Claude, the second line rose and the first went flat.

Both measures come from the Claude Enterprise Admin API, on Enterprise plans only, through `GET /v1/organizations/analytics/users` and its `science_metrics` object. The field `message_count` is the number of messages sent in Claude Science sessions, and `skills_used_count` is the total number of skill invocations in Claude Science sessions. They diverge because use of the Claude Science plugin in Claude adds to skill counts, whereas message counts cover only the standalone Claude Science app, which has closed. Of the two, `skills_used_count` is the one that reflects plugin activity.